**Lab exercise: seed a memory store before any agent runs**

*Goal.* Load reference notes into a Claude Managed Agents memory store from a Python script, check the result, and handle a path that is already taken. A memory store is a collection of small text documents that persists across agent sessions. Out-of-band seeding is one of the uses of the host-side API, `client.beta.memory_stores.memories.*`, along with review workflows and correcting bad memories. Memory stores are in public beta, and the SDK sends the `agent-memory-2026-07-22` header for you. Start with a `client` and an empty `store`.

**Part 1: write a memory.** `memories.create` takes the store ID, a `path` and the `content`.

```python
style = client.beta.memory_stores.memories.create(
    store.id,
    path="/reference/style.md",
    content="Write release notes in the past tense.",
)
```

Keep credentials, API keys and tokens out of the content, because memories are returned verbatim into every later session that mounts the store.

**Part 2: verify.** Branch on `type`, since `"memory_prefix"` entries have only a `path`.

```python
for m in client.beta.memory_stores.memories.list(store.id, path_prefix="/"):
    if m.type == "memory":
        print(m.path, m.content_size_bytes, m.content_sha256[:8])
    else:  # "memory_prefix"
        print(f"{m.path}/")
```

**Part 3: repeat Part 1.** The second `create` returns `409` with `memory_path_conflict_error`. Its `conflicting_memory_id` field identifies the memory that holds the path.

**Part 4: free the path by renaming.** An update with a new `path` moves the existing memory.

```python
client.beta.memory_stores.memories.update(
    style.id,
    memory_store_id=store.id,
    path="/archive/style_v1.md",
)
```

Creating at `/reference/style.md` now succeeds.

*Check your understanding.* What happens if you rename the new memory to `/archive/style_v1.md` too? That path is occupied, so the update returns the same `409` `memory_path_conflict_error` that you saw in Part 3.